**Q: My script runs `claude -p --worktree` a lot, and `.claude/worktrees/` keeps filling up. Shouldn't these clean themselves up?**

Not for those runs. A Claude Code worktree stays on disk after a non-interactive run with `-p`, and also after you exit a session started with `--worktree --tmux`. You remove these yourself with git:

```bash
git worktree remove <path>
```

If git refuses because the worktree is locked, unlock it first and then remove it:

```bash
git worktree unlock <path>
git worktree remove <path>
```

On Windows, update to Git for Windows 2.54 or later before removing a worktree that contains an NTFS junction. Older versions can also delete the files in the folder the junction points to.